**Which model identifiers Claude Code keeps as written on Amazon Bedrock**

If you configure `us.anthropic.claude-opus-5-5` or an application inference profile ARN yourself, Claude Code keeps it as you wrote it, and the same goes for anything on the value side of a `modelOverrides` entry. A model ID in Anthropic's own format is the exception, since it follows the mapping that the `/model` picker uses. Changing the preferred prefix through `ANTHROPIC_BEDROCK_REGION_PREFIX` therefore won't rewrite your own profile IDs, ARNs or override values.